**`availableModels` and Claude Code fallback chains**

The `availableModels` setting is the allowlist that restricts which models Claude Code may use. It also filters the fallback model chain, the ordered list of backup models configured with `--fallback-model` or `fallbackModel`. When Claude Code reads the chain, it drops any entry that `availableModels` doesn't permit, so that entry is never tried when a request fails over.